A vendor of warehouse-management software deploys its Claude-powered assistant on whichever cloud each customer already uses. The architect wants a way to try another model after a declined request that works on AWS, Google Cloud and Microsoft alike.

Client-side fallback is offered across those environments. It is SDK middleware, code that runs around each request, and it retries a refused Messages API request on the next model in a developer's list. It is in beta on every platform that has it:

- Claude API
- Amazon Bedrock
- Amazon Bedrock (bedrock-runtime)
- Claude Platform on AWS
- Claude Models on Google Cloud (Anthropic managed)
- Claude Models on Google Cloud (Google managed)
- Microsoft Foundry

The team adds the middleware to the SDK client with its fallback models and calls the beta Messages method. For a deployment where server-side fallback is available, that option is preferred, since it needs one request instead of two.